The Quality Register in the Claude for Manufacturing plugin is an internal dashboard, because it holds customer names and customer-notification deadlines. It carries each nonconformance report (NCR) and each 8D report by reference only, meaning the identifier and a one-line summary. The documents themselves never appear on it, and neither does any content from a redacted customer pack.